Each part of a fitness coach's reply should get its own card on screen, but the developer currently guesses where parts begin by looking for blank lines in the text.

The Claude Messages API stream states those boundaries directly. A reply is made of content blocks, and three events track each one. `content_block_start` fires when a new text or `tool_use` block begins. `content_block_delta` delivers an incremental update for each token or chunk. `content_block_stop` fires when the block finishes. With a stream from `client.messages.stream()` in the TypeScript SDK:

```typescript
for await (const event of stream) {
  switch (event.type) {
    case "content_block_start":
      openCard(event.content_block.type);
      break;
    case "content_block_delta":
      if (event.delta.type === "text_delta") appendToCard(event.delta.text);
      break;
    case "content_block_stop":
      closeCard();
      break;
  }
}
```

The card functions belong to the app. Tool input arrives in deltas of type `input_json_delta`, in the `partial_json` field.